**Our OAuth app got re-registered and now has a new `client_id`. Can I patch that onto the existing vault credential?**

`client_id` can't be edited. It is one of four immutable fields on a Claude Managed Agents (beta) vault credential, along with `mcp_server_url`, `secret_name` and `token_endpoint`. To change any of them, archive the credential and create a new one with the corrected values.

Archiving does two things. It purges the stored secret, so have the secret values ready for the replacement, since vault secrets are write-only and can't be read back. It also frees the credential's key (`mcp_server_url` or `secret_name`), so the new credential can reuse that key in the same vault without hitting the 409 for duplicates.